An integrator trimming a data feed sees three times recorded for one incident and figures the middle one can go, since the first and last already give the total duration.

The supplier-caused flag contract in Anthropic's claude-for-manufacturing plugin warns against exactly that cut. It says `determination_made_at`, the required stamp that `root-cause-capa` writes when the flag is raised, "is the field most likely to be dropped and the one that cannot be recovered." The other two, `escape_detected_at` and `rfq_issued_at`, bracket the window and are obvious, while the middle one separates investigation time from handoff time. Without it, the two segments collapse into a single number. The handoff segment, the dead time that Chain 5 (supplier-caused escape to alternate source) actually eliminates, then becomes invisible behind an investigation that legitimately takes weeks.